Sessions in Claude Managed Agents (beta) are stateful resources. A session runs an agent in its own isolated sandbox, configured by the environment whose ID is passed at creation, and its transcript persists until you delete it. This Python SDK call creates one, given an existing `agent` and `environment`:

```python
session = client.beta.sessions.create(
    agent=agent.id,
    environment_id=environment.id,
)
```